`WithOptions` preserves three things when its modifier passes no credential: the original client's credential, its `BaseUrl` and its `ExtraHeaders`. This is the behavior of the Anthropic C# SDK v13, the first C# release to use Claude API version `2026-10-21`. The modifier is the function that supplies the copy's options, and the carry-over happens even when it returns new `ClientOptions`. A modifier that does pass a credential replaces the client's own.